Each time the sailing-club software team brings up a new host, such as `regattas.example.com` or `login.example.com`, someone asks whether ownership has to be shown to Anthropic again. One engineer has even set a yearly calendar reminder to redo it.

Neither chore is needed for Sign in with Claude, the beta feature that lets people use a Claude account to enter your product. You prove a domain in the Claude Console by adding the DNS TXT record it gives you and clicking **Check** until the domain reads **Proven**. From then on, `example.com` stays proven, and the proof covers its subdomains, so both hosts above already count.

Coverage doesn't make homepage moves free. Adding, removing, or changing the homepage's hostname on a live OAuth app, even to a subdomain, limits sign-in to test users until Anthropic approves it.